A freelance consultant, Tomás, looks after two online stores. One runs on Shopify and the other on WooCommerce, and both advertise on several networks. Before adding a tool to Claude, he wants to know whether one connection can reach all of these places.

Windsor.ai for Shopping Feeds, a plugin in the Claude marketplace, puts eight data sources on one server, according to its listing. They are Meta Ads, Google Ads, Google Analytics 4, Google Search Console, Google Merchant Center, Shopify, Microsoft Ads (Bing Ads) and WooCommerce. Both of his store platforms are on that list, next to three ad networks.

The link is made by the plugin's included connector, named Windsor Shopping, which connects to `mcp.windsor.ai`. That address is the one Tomás sees under "What's included" on the listing.